"Create backups before editing" is a best practice for applications that implement the Claude API's text editor tool (`str_replace_based_edit_tool`). Your application, which runs the tool's commands client-side, should copy a file before it allows Claude to edit that file. The practice applies especially to important or production code. Location matters as well: keep the backup directory outside the directories that Claude can edit.